**"Apply settings from your organization?" window in Claude Desktop**

The **Apply settings from your organization?** window appears after Claude for Government sign-in or at every launch, and Claude Desktop can quit when the user dismisses it. It shows when two conditions hold: the bootstrap address (the setting that tells the app where to reach Claude for Government) was entered in the app or set per user, for example under `HKEY_CURRENT_USER`, and the user has not yet clicked **Allow**. If the address in the window is not on your agency's host, check the bootstrap address configured on that device.